**`aws configure sso --use-device-code` for Code sessions over SSH**

```
aws configure sso --use-device-code
```

This command is what each user runs on a Linux or macOS SSH host when Claude Desktop on 3P (the third-party inference deployment) is configured with the `inferenceBedrockSso*` keys. It sets up an AWS profile on the host and needs no browser there. Code sessions over SSH sign in with a host profile that uses the account in `inferenceBedrockSsoAccountId` and the role in `inferenceBedrockSsoRoleName`. The step does not concern the Bedrock Mantle provider, which ignores the `inferenceBedrockSso*` keys.